# Troubleshooting Claude Code tool errors on versions from before mid-May 2026

Several tool failures in Claude Code depended on the installed version. Compare the output of `claude --version` with the entries below.

**Symptom: reading a large file ends in a hard error.**
A whole-file read past the token limit used to fail. Version 2.1.145 (May 19, 2026) changed the Read tool to hand back a truncated first page carrying a "PARTIAL view" notice. That notice means only the start of the file was returned.

**Symptom: a search that finds nothing is flagged as failed.**
Version 2.1.144 (May 19, 2026) stopped reporting a "no matches" result, exit code 1, as a command failure for `egrep`, `fgrep`, `git grep` and `git diff`.

**Symptom: an edit is blocked although the file was viewed in the shell.**
Also in 2.1.144, viewing a file with `head` or `tail` began to count for the read-before-edit check.

**Symptom: PowerShell behaves differently on Windows after an update.**
Version 2.1.143 (May 15, 2026) made two changes, each with its own opt-out:

| Change | Opt out with |
|---|---|
| The PowerShell tool passed `-ExecutionPolicy Bypass` | `CLAUDE_CODE_POWERSHELL_RESPECT_EXECUTION_POLICY=1` |
| The tool was on by default on Windows for Bedrock, Vertex and Foundry users | `CLAUDE_CODE_USE_POWERSHELL_TOOL=0` |

**Symptom: files vanished when a worktree was cleaned up.**
Cleanup once fell back to `rm -rf` if `git worktree remove` failed. Version 2.1.143 removed that fallback, which prevented the loss of gitignored or in-progress files.